A chief operating officer at an investment firm is deciding whether an AI model belongs only with the deal team or across the whole business. He looks for a peer that has explained its choice.

Carlyle did so on Anthropic's Claude for financial services page. It said it adopted Claude as a key part of its AI technology stack for three reasons: strong coding capabilities, agentic reasoning, and continual advances in both the underlying models and key features. On the question of reach, Carlyle called Claude "a core tool for delivering value across our firm from investing to operations to portfolio management." The statement refers to Claude in general and names no model version. For the executive's question, Carlyle's account describes firm-wide use spanning all three areas.